**The `document` block in a deployment's `user.message` event**

A `document` block adds document content to a `user.message` initial event in `POST /v1/deployments` (Claude API, beta Managed Agents). Its `source` can be `base64` (with `data` and a `media_type` such as "application/pdf"), `text` (with `data` and a `media_type` that must be "text/plain"), `url` (with the `url` to fetch), or `file` (with `file_id`). Two optional fields are available: `title`, and `context`, which gives the model additional context about the document.

```json
{
  "type": "document",
  "title": "Release checklist",
  "source": {"type": "text", "media_type": "text/plain", "data": "1. Run tests. 2. Tag the build."}
}
```